Claude Code's OpenTelemetry metric `claude_code.code_edit_tool.decision`, which counts permission decisions on code editing tools, has four attributes of its own beyond the standard ones. `tool_name` is `"Edit"`, `"Write"` or `"NotebookEdit"`. `decision` is `"accept"` or `"reject"`. `source` says where the decision came from and is one of `"config"`, `"hook"`, `"user_permanent"`, `"user_temporary"`, `"user_abort"` or `"user_reject"`. `language` gives the programming language of the edited file, such as `"TypeScript"` or `"Python"`, and reads `"unknown"` when the file extension is not recognized.